A new head of innovation at a fashion retailer is planning her first meetings with staff and has a polished demo ready. Anthropic's Enterprise AI Transformation Guide for Retail would have her ask questions first. It argues that the most successful AI transformations begin with deep listening rather than technology evangelism, and suggests asking teams about their biggest frustrations, which processes feel broken, and where manual work slows time-to-market. Its reasoning is that starting from frustrations builds trust and ensures the AI strategy addresses real needs. The guide gives two examples. Category managers become advocates when AI targets the manual spreadsheet work that keeps them from strategic assortment planning. Customer service representatives champion tools that handle repetitive order status inquiries, because those tools let them focus on complex customer issues.